**I mostly work in Python. Can I run the Promptfoo evals from the claude-cookbooks summarization guide with just Python on my machine?**

Python alone is not enough. The evaluation suite in the summarization guide of Anthropic's claude-cookbooks repository runs on Promptfoo, and Promptfoo needs node.js and npm installed on your system. With those two in place, you can either install Promptfoo with npm or run it directly with npx. The guide takes the npx route, so its commands start with `npx promptfoo@latest`, as in this one for viewing results:

```
npx promptfoo@latest view
```